`timeout` on `HookMatcher`, the Python Agent SDK (`claude-agent-sdk`) dataclass that matches hook callbacks to events or tools, is a `float | None` measured in seconds. Leaving it out applies the default for the event: 600 seconds for most events, and 30 seconds for `UserPromptSubmit`, the event called when a prompt is submitted.

```python
async def check_bash(
    input: HookInput, tool_use_id: str | None, context: HookContext
) -> HookJSONOutput:
    ...

bash_matcher = HookMatcher(matcher="Bash", hooks=[check_bash], timeout=60)
```